# Help desk questions about MCP restrictions in Claude Code

Organizations can restrict the Model Context Protocol (MCP) servers that Claude Code loads. These questions come from users who run into those restrictions.

**Why can't I remove a server I never added?**
It probably comes from `managedMcpServers`, a setting that gives remote servers to every user in addition to their own. `claude mcp remove` replies `MCP server "<name>" is provided by your organization (managed settings) and cannot be removed locally.` Administrators deliver this setting through server-managed settings, a gateway policy, `managed-settings.json`, an MDM profile, or the HKLM registry, and it has no effect from other sources.

**My server worked earlier in this session. Why does Reconnect fail?**
If choosing **Reconnect** or re-enabling the server in `/mcp` shows `MCP server <name> is blocked by enterprise managed policy`, the server became blocked while the session was running.

**What does the message about plugins mean?**
`Cannot add MCP server: your organization's managed settings allow only MCP servers that plugins provide` is the response to `claude mcp add` when `strictPluginOnlyCustomization` is `true` or has `mcp` among its values.

**Why does `claude mcp list` mention servers on this computer?**
An administrator turned off **Allow local MCP servers** in the Enterprise Admin Console. From Claude Code v2.1.335 on, the command then prints `Your organization blocks MCP servers that run on this computer unless your admin allows them.`

**Why does `claude --chrome` quit immediately?**
With `managed-mcp.json` (an administrator's fixed server set) present, Claude Code exits at startup for a user who could otherwise run Claude in Chrome, saying that the managed MCP configuration blocks it. An administrator can let the built-in Claude in Chrome server run by setting `allowClaudeInChromeWithManagedMcp` on the device through an MDM profile, the HKLM registry, or `managed-settings.json`. Neither server-managed settings nor user-writable sources work for it.